**Go/no-go checklist for EFS storage kickoff**

*Project manager here. What must be true before engineers start on an S3 bucket for Sealed Safety Data?*

Four items need a yes before work begins on Enterprise Frontier Safeguards (EFS, beta) customer-owned storage on Amazon S3:

1. You have an Organization Admin in the Claude Console, who gets the setup file and connects the bucket.
2. Your organization has access to EFS. The Console's Programs page shows it with a **Configure** button when that's the case.
3. You have a cloud account for the bucket. Anthropic recommends a dedicated one.
4. No automation deletes the bucket, its key, or the roles. Some test accounts run a cleanup job, so ask the team that manages the account; deleting any of these stops the bucket from working.